**Q: If a test gets in Claude's way during a bug fix, it's fine to let it adjust the test too, right? Everything ends up green either way.**

Anthropic's AI-native SDLC playbook (August 21, 2026) says otherwise. It holds that the feedback loop, the set of checks a session runs on its own work, itself needs protecting, because an agent fixing code must not be able to weaken the check on that code. The playbook offers two ways to do it. One is a hook, a deterministic control that runs on each matching action, set to block edits to test files during a fix task. The alternative is to check the diff in review and reject any change that touches a test.